A file uploaded to the Claude Files API with no expiration stays stored until someone calls `DELETE /v1/files/{file_id}` on it. File responses signal this state with a `null` value in one field. Had the upload carried `expires_in_seconds`, the same field would hold an RFC 3339 timestamp instead. That field is `expires_at`, and you see it only when the request does not send the older beta header `files-api-2025-04-14`.